**Ordinary, individual usage as the basis for plan limits**

Ordinary, individual usage was the pattern that Anthropic assumed for Pro and Max subscribers working in the Claude Science desktop app. The figures resting on that assumption were the advertised usage limits for the Pro and Max plans. Anthropic has since closed the standalone app, with access ending on December 16, 2026 (January 8, 2027 for Enterprise), and moved Claude Science into Claude.